**Q: Is `size_bytes` in the Claude compliance project document metadata a character count? I've been treating it as one.**

No, it counts bytes. In the response of `GET /v1/compliance/apps/projects/documents/{document_id}/metadata` in the Claude API, `size_bytes` is a number that gives the size in bytes of the document content once it is encoded as UTF-8. A character count can come out different, since UTF-8 uses more than one byte for many characters. To reproduce the figure, fetch the text from `GET /v1/compliance/apps/projects/documents/{document_id}`, encode it as UTF-8 and measure the byte length. The `md5` field in the same metadata response is computed over that same UTF-8 encoding of the text.